The custom `Tool` object in the Claude Messages API has a `name`, which is how the model calls the tool and how it appears in `tool_use` blocks. The name is 1 to 128 characters long and must match `^[a-zA-Z0-9_-]{1,128}$`. The `type` field is optional and may be `"custom"` or null. The `input_schema` field is a JSON schema defining the shape of the `input` that the tool accepts and that the model will produce.

```
type: optional "custom" or null
name: string
input_schema: object
  type: "object"
  properties: optional map[unknown] or null
  required: optional array of string or null
```